**Two Skills changes to check when upgrading a Claude SDK**

Once an SDK's beta Skills methods drop the `skills-2025-10-02` header, as in Python 1.2.0, TypeScript 0.122.0, Go 1.68.0, Java 2.59.0, Ruby 1.67.0, and C# 12.44.0, two things differ. Removing a Skill takes every version of it along, which is the new behavior of `client.beta.skills.delete()`. Code that refers to the container Skill reference in beta Messages also needs a new type name: what was called `BetaSkill` before goes by `BetaContainerSkill` in these versions.